**When Anthropic has turned off tenant usage keys for a tenant**

Anthropic can turn off tenant usage keys (beta) for a Claude for Government tenant, which stops those keys from reading usage and estimated cost through the Analytics API. The step to take in that case is to get in touch with the tenant's Anthropic representative. A script can recognize the situation by its response: status 403 with the code `tenant_usage_keys_unavailable`.